**Q: How full is my Claude Code self-hosted fleet? My runners are short-lived, so I don't trust counters.**

Use gauges. The runners in a Claude Code self-hosted environment (public beta, Team and Enterprise plans) export two Prometheus gauges that give utilization when you compare their sums:

```text
sum(claude_code_self_hosted_runner_active_sessions)
sum(claude_code_self_hosted_runner_capacity)
```

The first is active sessions across your runners, and the second is total capacity. Both are valid at every scrape regardless of how long a runner lives. That makes them usable on one-shot runners (`--capacity 1` with the default `--drain-grace-sec 0`), where the end-of-session counters such as `sessions_completed_total` increment just before the process exits and are rarely scraped.